**If I list my organization's Claude Tag Bundles through the API, I get every single one back, right?**

Not quite. The List Bundles endpoint in Anthropic's beta organization API leaves out one kind: a Bundle that Claude Tag manages for itself is not listed. The call that lists the organization's Bundles is:

```
GET /v1/organizations/claude_tag/bundles
```

Results are sorted by `created_at` with the newest first, so a Bundle you just created appears ahead of older ones. Read the response as the organization's Bundles minus any that Claude Tag manages for itself, not as a complete inventory.